"Industries and communities that historically lacked resources for professional research can now tell their stories with unprecedented depth and authority." David Boyle, who said this, framed AI-assisted research as amplifying human expertise rather than replacing it. His team anticipated two future uses of Claude: longitudinal analysis drawing on previous editions of its "State of Electronic Music" report, and proactive help in spotting research gaps and missing perspectives. Boyle is the founder of Audience Strategies.